A video-streaming company likes the results Claude Fable 5.2 gives on its giant codebase and hopes to keep them while letting a cheaper model do the reading. On Claude Managed Agents, this is a Fable 5.2 orchestrator, the model that assigns work, calling Claude Sonnet 5.5 subagents once per part.

Anthropic's internal defect-search benchmark shows this is a trade of quality for cost. The pairing, with the orchestrator at `high` effort, scored a mean F1 of 0.833 for $165 per run. Against Fable 5.2 alone, it was 3.2 points lower than at `low` for 54% less, 4.3 lower than at `medium` for 56% less, and 7.5 lower than at `high` for 71% less. Fable 5.2's runs took place before its release.

The company should adopt the pairing if roughly halving spend or better justifies those lost points, and keep Fable 5.2 alone otherwise.